# Self-test: secret manager settings for self-hosted Claude Managed Agents

A self-hosted Claude Managed Agents server can hold vault credentials in a secret manager chosen by `secret_store.type`. Answer each item before reading on.

**1. A file has `type: gcp_secret_manager` and a `region`. What is wrong?**
`secret_store.region` belongs to `aws_secrets_manager` alone, where it is required and gives the AWS Region that holds the secrets. Google Cloud requires `secret_store.project` instead, the ID of the project that holds them.

**2. Which setting takes a value like `https://my-vault.vault.azure.net`?**
That is `secret_store.vault_url`, required for `azure_key_vault` and limited to it.

**3. With `type: hashicorp_vault`, can `approle` be added as a fallback to `kubernetes`?**
No. Exactly one login method is set: `token_file`, `kubernetes`, or `approle`.

**4. Who keeps the token current under `token_file`?**
Another process does, such as Vault Agent. `secret_store.token_file` (`CMA_SECRET_STORE__TOKEN_FILE`) gives the path of the file that holds the token.

**5. What does the server present under the `kubernetes` method, and when?**
It presents a service account token at each login. The path comes from `secret_store.kubernetes.service_account_token_file`, which defaults to `/var/run/secrets/kubernetes.io/serviceaccount/token`. The required `secret_store.kubernetes.role` names the Vault role to log in as, and that role must be bound to the server's service account.

**6. Does the AppRole `secret_id` go in the settings file?**
No. `secret_store.approle.secret_id_file` gives the path of a file that contains it. The role's ID is given directly as `secret_store.approle.role_id`. Both settings are required with `approle`.

**7. Vault mounts its Kubernetes method at `k8s-prod`. What changes?**
Set `secret_store.kubernetes.mount_path` to `k8s-prod`, since the default is `kubernetes`. The AppRole counterpart, `secret_store.approle.mount_path`, defaults to `approle`.